Nine tools appear under one PDF plugin in the Claude marketplace on claude.com. Three of their names begin with `submit_`: `submit_page_data`, `submit_save_data` and `submit_viewer_state`. Five contain `pdf`, namely `list_pdfs`, `display_pdf`, `read_pdf_bytes`, `save_pdf` and `poll_pdf_commands`, and the remaining one is simply `interact`. Together they make up the tool list of pdf-viewer, the plugin that offers an interactive viewer for PDF files.